**Our TypeScript code reads `has_more` and `last_id` from `client.beta.files` types. Can dependency updates run freely?**

*We haven't had time to rework the pagination around the Claude Files API yet.*

Hold the Anthropic TypeScript SDK below 0.122.0 until that rework is finished. In earlier releases, the types in the beta Files namespace describe what the `files-api-2025-04-14` beta header returns, including the list response `{ data, has_more, first_id, last_id }`. From 0.122.0, `client.beta.files` no longer sends that header and returns the stable shapes instead, where a list is `{ data, next_page }`.

Other SDKs have their own cutoff, for example 1.2.0 for Python and 1.68.0 for Go. Code that depends on the old beta types should remain on a release before its SDK's cutoff, then upgrade once it has migrated off those types.